Console Admin API keys are the fitting choice for managing a Claude Console organization in two cases: a tool that accepts only a key, and an automated job with no identity provider. The key is a stored secret, and its owner is the organization, not any one person. The alternative credential, a token with the `org:admin` scope, is short-lived and acts as a person or a service account.